Say a company moves its collector from `gateway.example.com` to another hostname and wants Claude API OpenTelemetry spans to follow. The admin re-enters the destination's header values, such as the `authorization` credential. When a **Traces endpoint URL** is set, the admin also points it at that same new host or empties it. Both steps are required whenever the host changes in the destination's **OTLP endpoint URL**.